The macOS Reference Map in the partner-built Zoom plugin for Claude singles out four notable API surface areas of the Zoom Meeting SDK for macOS. The first is the ZoomSDK service/controller interfaces. The second is the set of modules for meeting, audio, video, share, webinar and breakout. Third come the interfaces related to AI companion, smart summary and avatars, and the last area is the raw data helper/delegate interfaces.